The process-letter skill, part of the Investment Banking plugin in Anthropic's anthropics/financial-services repository, treats the final bid or second round letter as adding requirements beyond the indication of interest (IOI). The letter provides the draft purchase agreement (SPA/APA) and requests a markup of it. It requires committed financing letters, specifies what confirmatory diligence is expected, and sets out the duration and conditions of any exclusivity period.